`data_refreshed_at` is a top-level field in the response of `GET /v1/organizations/analytics/usage_report`, the legacy Claude API usage report for Claude Enterprise organizations (key scope `read:analytics`). It is the RFC 3339 timestamp of the newest data refresh that the request reads. The value is determined when the first page is served, and later pages return the same value unless the first page returned null. It is null when no export yet covers any part of the requested range, and every bucket's `results` list is then empty.